An error like `on("ui.render") after the test first called $` from `claude plugin test` points to a stub registered too late in a Claude Code mod test. Stubs are the stand-in hooks that supply Claude Code's answers, and once the test has called any method on its `$` object, such as `$.tool.call`, no more can be added. Fix it by moving all `on(...)` registrations to the top of the TypeScript test body, ahead of the first use of `$`.